**Four secrets a new deployment's repository needs**

Four repository secrets go into the target GitHub repo of a new deployment: `AWS_ACCESS_KEY_ID`, `AWS_SECRET_ACCESS_KEY`, `AWS_AGENTCORE_ROLE_ARN` and `GITHUB_TOKEN`. Of these, `GITHUB_TOKEN` is normally supplied automatically. Two checklist items precede the secrets: creating the target repository itself and uploading every workflow file matching `.github/workflows/*.yml`. This list belongs to the GitHub setup portion of the new-fork checklist for the Long-Horizon Coding Agent demo, Anthropic's archived re:Invent 2025 system that builds full-stack applications from GitHub issues.